Section 7 (Third-Party Work) of the Claude for Financial Advisors Individual Contributor License Agreement v2.2 allows a contributor to submit work that is not their original creation to Anthropic, PBC. Such work goes in separately from any Contribution, the agreement's term for an original work of authorship that the contributor intentionally submits. The contributor must identify the complete details of the work's source and of any license or other restriction of which they are personally aware, including but not limited to related patents, trademarks, and license agreements.